**How can I tell whether HubSpot is working in Claude Tag?**

*Just clicked Connect on the HubSpot connector. Is there a quick test before I announce it to the team?*

Ask Claude directly. Go to a channel where the Claude Tag HubSpot connector is on, start a new thread, and send:

```text
@Claude what can you access from this channel?
```

Claude replies with a list, and HubSpot shows up in it once the connector is live. Both conditions count for this check: the channel must be one where the connector is on, and the thread should be new, since new threads pick up the connector on their own.